**Mode A and Mode B of tres-rollup-review compared**

The tres-rollup-review skill belongs to the TRES Finance plugin for Claude Code. In either of its two modes it does the same job: it works out the exact set of sub-transactions a fully specified rollup rule would claim, all filters applied, and flags real problems such as zero matches, overlap or config mistakes. In neither mode does it execute a mutation or design a rollup; proposing new rules belongs to the tres-rollup-rules skill. The modes differ in how they begin and what they return.

**Who starts it.** Mode A is a pre-create quality gate that tres-rollup-rules invokes via the Skill tool. Mode B is standalone, used when someone asks for a review of submitted or pending rules. The skill's trigger phrases include "what would this rollup rule actually match", "preview the rollup impact", "how many transactions would this rule catch" and "check my pending rollup rules".

**Where the rules come from.** In Mode A the candidate rule objects are already in the conversation, because the review instructions load into the same context; they are not handed over as arguments. In Mode B the subject is a submitted rule or existing pending rules, fetched with `subTransactionRollupRule(status: "Pending", limit: 50)`. That status filter is title-case, with `"Active"` and `"Disabled"` as the other values.

**What comes out.** Mode A goes through candidates one at a time and yields one verdict line for each. Mode B yields a per-rule findings summary.

**How it ends.** Mode A returns control to tres-rollup-rules Step 2.5. Mode B ends early when `totalCount` is 0, with Claude told to say "No pending rollup requests in this org".